Mei's MCP server at an insurance brokerage holds a folder of instructions for filling PDF forms. She has to describe that folder to Claude in a reply and isn't sure which fields the description needs.

With Skills over MCP, which lets an MCP server give Claude skills, the description is an entry in the `skills/list` result. Each entry covers one skill and has three members: `uri`, the address of `SKILL.md`; a `frontmatter` object; and a `resources` array of the skill's files.

```json
{
  "uri": "skill://pdf/SKILL.md",
  "frontmatter": { "name": "pdf", "description": "Fill PDF forms" },
  "resources": [
    {
      "uri": "skill://pdf/SKILL.md",
      "digest": "sha256:ee6024f82b2b67a88a67e49b6a8e90d82ce5084f5e5df5cb26c7a3c6d392b3ae",
      "size": 89
    }
  ]
}
```

Claude compares `uri` values as exact strings, so Mei writes the address identically everywhere it appears. `SKILL.md` shows up twice in this entry: as the entry's own `uri` and as a listed file in `resources`.